**I deleted `output_config` to stop a pre-warm error. Did I remove too much?**

*Production sends both a format and an effort level in `output_config`. My zero-token cache warm-up failed until I dropped the whole object.*

Yes: only one of those fields was the problem. On the Claude API, `output_config.format` combined with `max_tokens: 0` produces `invalid_request_error`. `output_config.effort` is accepted, and it should equal the effort value of your real traffic, because effort is rendered into the prompt and a different setting can write a cache entry that production never hits. Restore effort and leave format out. If production uses `"high"`, the Python SDK call looks like this (add your `thinking` value too if production uses adaptive thinking):

```python
client.messages.create(
    model="claude-opus-5-6",
    max_tokens=0,
    output_config={"effort": "high"},
    system=[{
        "type": "text",
        "text": SYSTEM_PROMPT,
        "cache_control": {"type": "ephemeral"},
    }],
    messages=[{"role": "user", "content": "warmup"}],
)
```